**UI generation prompts after Claude Sonnet 4.6**

*I generate frontend code with prompts tuned on Claude Sonnet 4.6. What should I recheck for Claude Sonnet 5, and would Claude Opus 4.8 be a different list?*

Design and frontend defaults are named directly in "Prompting Claude Sonnet 5" as a difference from Claude Sonnet 4.6. That guide also covers response length, effort and thinking-depth calibration, tool use triggering, and literal instruction following. The topic list in "Prompting Claude Opus 4.8" contains those same five areas and adds one more, subagent control. Each model still has its own page, so read the guide for whichever model you deploy.